Two colleagues share a Python tool that turns support tickets into release-planning summaries. On one laptop it authenticates with an old API key exported in a shell profile, although the owner wants her named AWS profile used.

The beta `AnthropicAWS` client for Claude Platform on AWS resolves credentials in a fixed order, beginning with values passed at creation:

1. `api_key`, sent as an `Authorization: Bearer` header
2. `aws_access_key` plus `aws_secret_key`, signed with AWS SigV4
3. `aws_profile`, SigV4 with a named profile
4. The `ANTHROPIC_AWS_API_KEY` environment variable, sent as `Authorization: Bearer`
5. The default AWS credential provider chain, SigV4

Her exported key sits at step 4 and beats the default chain at step 5. Passing the profile explicitly moves it to step 3:

```python
from anthropic import AnthropicAWS

client = AnthropicAWS(aws_profile="planning", aws_region="us-west-2")
```